**HCPCS Level II and CPT Lookup Compared: Step 2 of the procedure-coding Skill**

Step 2 of the procedure-coding skill in Anthropic's anthropics/healthcare repository is titled "Find each code with the lookup tools." By this point Claude has abstracted a list of billable services from the clinical note, and one instruction covers the whole list: search for every item before committing to a code. The tools and inputs differ between the two code systems.

**Code shape.** An HCPCS Level II code is one letter plus four digits and covers items that CPT does not. A CPT code has five digits, or four digits plus F (####F) for a Category II tracking code.

**Search.** For HCPCS Level II, Claude calls `search_codes` with the name of the supply, device, drug, or service. For CPT, it calls `cpt_search_codes`, provided a CPT lookup connector is available, and words the service plainly, as taken from the note.

**Date.** The HCPCS Level II search passes the encounter date as `as_of`, and the confirmation call repeats that date. The CPT instructions mention no such parameter.

**Confirmation.** HCPCS Level II candidates are checked with `validate_code`. CPT candidates are checked with `cpt_lookup_code`.

**Missing connector.** The skill's README calls the `hcpcs_codes` MCP connector required for Level II coding and says that the skill will not propose Level II codes from memory. CPT has a fallback. With no CPT connector available, Claude is told to propose codes from its knowledge of the current code set and to say that they are pending verification against the user's licensed CPT reference. The reason given is licensing: CPT descriptors are AMA-licensed and do not come bundled with the skill.